**Which setups do the computer use `effort` benchmarks cover?**

*I heard "use `medium` effort for computer use" and have been repeating it as a universal rule. Is it?*

No, it's narrower than that. The recommendations come from internal benchmarking of the `computer_20251124` tool version, which requires a beta header, and they vary by model:

- **Claude Sonnet 4.6 and Claude Opus 4.6:** start from `medium`, which gives the best accuracy-to-cost ratio.
- **Claude Opus 4.7:** start from `high`, and switch to `low` when the workload is high-throughput or cost-sensitive.

Your rule therefore holds for two of the three models, and it sets Claude Opus 4.7 below its suggested default. These settings describe `computer_20251124`; they aren't stated as benchmarks for the newer `computer_toolset_20260801` toolset.